**A 500 ms delay before showing existing Zoom participants**

A pause of 500 ms gives all participants time to load before an app lists them with `client.getAllUser()` in the Zoom Video SDK for Web. Two conditions then decide who gets a `stream.attachVideo()` call: the user's `bVideoOn` must be true, and the user must be someone other than the current user. The partner-built Zoom plugin's example in Anthropic's knowledge-work-plugins repository wraps this logic in `renderExistingParticipants()`.

```javascript
await new Promise(resolve => setTimeout(resolve, 500));
const users = client.getAllUser();
```